`outputSchema` is an optional field of a Model Context Protocol (MCP) `Tool` that defines the structure of the output returned in the `structuredContent` field of a `CallToolResult`. In the 2026-07-28 schema it can be any valid JSON Schema 2020-12, so its root need not be an object, unlike `inputSchema`. A `list_users` tool can declare an array:

```json
"outputSchema": {
  "type": "array",
  "items": {
    "type": "object",
    "properties": {
      "id": { "type": "string", "description": "User ID" },
      "name": { "type": "string", "description": "User name" },
      "email": { "type": "string", "description": "User email" }
    },
    "required": ["id", "name", "email"]
  }
}
```